**400 `invalid_request_error` from the routine fire endpoint**

HTTP 400 with error type `invalid_request_error` is what the experimental Claude Code routine fire endpoint (`POST /v1/claude_code/routines/{routine_id}/fire`) returns in three situations. The `anthropic-version` header may be missing or unsupported. The optional `text` field, which passes initial context to the run, may be longer than 65,536 characters. Or the routine, a saved configuration on Claude Code on the web, may be paused. The endpoint accepts every API version from `2023-06-01` on, for example `anthropic-version: 2026-10-21`.